**`groups_claim` with providers that other organizations share**

`groups_claim`, in a self-hosted Claude Managed Agents issuer entry, selects the token claim that the server reads as groups. If the provider uses one issuer URL for all customers, choose a claim whose values only your own callers hold. For GitHub Actions, one such claim is:

```yaml
groups_claim: repository_owner_id
```

Google's tokens have no groups, so use `sub` there. Don't match on `email`, because a personal account can have a company address.